A developer of a recipe-nutrition checker asked his agent to print the plan behind last night's big job, and he is about to file the output as the official log. He should label it differently.

In Claude Managed Agents (beta), the plan is a dynamic workflow, and the agent prints it by writing it out again from its own context. The result is the agent's copy and not a record kept by the platform.

A check is available. The `workflow_run.created` event of that same run lists the names of its phases, so he compares the phase names in the printout with those in the event. The event cuts names to 64 characters, so a longer printed name is compared on its first 64. If the names don't match, he treats the workflow as unavailable and works from the events and threads.